Two slides can show the same overall amount of lymphocytes while the cells sit in different parts of the tissue. A translational researcher who cares about that difference finds a whole-slide average too blunt. The spatial organization features of Owkin's Pathology Explorer, available in Claude through the Owkin connector, break density down by location. Three region types are supported: tumor, tumor core, and tumor core stroma. For every cell type, `density_{cell_type}_in_{region}` gives the density of that type inside the chosen region, and for every region, `area_{region}` gives how much area it takes up in the slide. The researcher can ask Claude to compare lymphocyte density in the tumor core with that in the tumor core stroma for TCGA H&E slides. The integration is for Research Use Only.